# Migration checklist: retiring a hand-written HTTP layer for Managed Agents

A team that started on Claude Managed Agents (beta) with its own HTTP helper can hand much of that code to the official tools. The CLI and the SDKs drive the same endpoints that the helper calls, so the move changes the client and not the underlying API. Work through the helper one responsibility at a time.

- [ ] **Calls that define agents and environments.** Move these definitions into version-controlled files and sync them with `ant apply`. That is the recommended route for most users.
- [ ] **The constant holding `managed-agents-2026-04-01`.** The helper had to send it as `anthropic-beta` on Managed Agents requests, on top of the version header and key. SDK calls on `client.beta.agents`, `environments`, `sessions`, `vaults`, `deployments` and `deployment_runs` include it automatically, so migrated code can drop the constant.
- [ ] **Beta headers on file and skill requests.** Remove them. The Files and Skills APIs are out of beta and work without `anthropic-beta`.
- [ ] **Tooling that looks only for `x-api-key`.** The API accepts the key in `x-api-key` or in `Authorization: Bearer <key>`. SDK releases that send `anthropic-version: 2026-10-21` use the Bearer form, so request-matching tests or recorded fixtures written around `x-api-key` need updating.
- [ ] **Scripts that stay on raw HTTP.** They still set everything themselves. A request to a sessions endpoint, for instance, carries these three headers:

```
anthropic-version: 2026-10-21
x-api-key: <key>
anthropic-beta: managed-agents-2026-04-01
```

The second line may be replaced with `Authorization: Bearer <key>`. Every endpoint requires the version header and one form of the key. Memory store requests use a different third line, `anthropic-beta: agent-memory-2026-07-22`, and return a 400 if both beta values are sent.